A founder is about to advertise a meal-kit service for the first time. He knows the websites of three rivals and wants to see how they pitch themselves. After that he wants campaigns built, but nothing should start running before he has looked it over.

Two skills in the Adspirer Search Ads plugin for Claude match these steps. The `adspirer-search-competitors` skill researches public competitor ads and messaging, and it works on domains that the user supplies, so the founder provides the three rival domains himself. The `adspirer-search-campaigns` skill plans Google Ads or Microsoft Advertising campaigns from research and creates them. Those campaigns are user-approved, and they are created in a paused state, which suits his wish to review them first.